**Filling a missing clock-out in Gusto**

When a shift lacks a clock-out and the owner supplies the real times, those exact times can be saved. The owner sees them first, guesses are excluded, and the existing shift is changed with an `update` so that no duplicate entry appears. Blank clock times on re-reading a contractor's confirmed hours are expected and are no reason to write a second time. In Anthropic's payroll-prep skill (small-business plugin), the single tool allowed to alter a punch this way is Gusto's `record_time`.